**Where does Anthropic think structured outputs matters most?**

When it announced structured outputs for the Claude Developer Platform on November 14, 2025, Anthropic named three uses where accuracy is critical. The first is data extraction, when downstream systems rely on error-free, consistent formats. The second is multi-agent architectures, where consistent communication between agents is critical for a performant, stable experience. The third is complex search tools, where several search fields have to be filled in accurately and must conform to specific patterns. Structured outputs, which launched for Claude Sonnet 4.5 and Opus 4.1, makes API responses match a developer's JSON schemas or tool definitions.